**Can any customer employee redo the link?**

*Our operator service account was archived. I planned to unlink everyone tonight, create fresh user profiles, and email our usual developer contacts a link. Problems?*

Two of them. In Linked billing, which is in beta, linking again after an archive has to be done by a person with the Admin or Billing role at each customer, and your developer contact might hold neither. Agree on a time with the right person before you begin unlinking.

Also skip the fresh profiles: each customer links again with their existing user profile. Once the app has its new operator and a customer has linked, your back end stores the new connection ID and OAuth tokens in place of the earlier ones.